A business owner who has not connected Apollo can still get a ranked prospect list and drafted outreach from Claude. Web research together with an export of the owner's customers, such as an uploaded CSV, is an intended way to run the flow. The grow-pipeline skill in Anthropic's small-business plugin states this directly, instructing Claude that the absence of Apollo is no reason to halt.